**Q: What goes in the "Top Call" of a note drafted with the morning-note skill from anthropics/financial-services?**

The Top Call is the first section after the header, and its headline states the one thing portfolio managers (PMs) need to hear. Beneath the headline come 2-3 sentences on the key development and why it matters, then the stock impact: the price target and whether the rating is reiterated or changed. The morning-note skill's template writes it this way:

```
**Top Call: [Headline — the one thing PMs need to hear]**
- 2-3 sentences on the key development and why it matters
- Stock impact: price target, rating reiteration/change
```